Claude Code treats an `AGENTS.md` file as project instructions in every session, except sessions that can't read that file. If you'd rather it didn't, there are two routes: choose which instruction files load, or run `/plugin` and disable the built-in mod (a plugin that ships as part of Claude Code) responsible for the loading. Its searchable name is `cc-plugin-agents-md`.